After two fitness-app companies merged, their coaching backend kept API keys from both former organizations and picks one at random for each call. A refused workout-plan request is resent to another Claude model with the token that the refusal returned, and some of those resends hit a 400 `invalid_request_error`:

```text
fallback_credit_token: does not belong to this organization
```

The token comes from fallback credit (beta, header `fallback-credit-2026-07-01`), which keeps such a retry from paying twice to cache the conversation. The message appears when the retry arrives from an organization other than the one that was refused. The backend should remember which credentials made the first call and use those same credentials for the retry. A deployment on Amazon Bedrock or on Claude Models on Google Cloud (Google managed) sees the message end in `this account` rather than `this organization`.